# How to sort Claude API failures in the Anthropic Go SDK

The Anthropic Go SDK reports API errors through a single type, `*anthropic.Error`. There is no family of classes to catch, so a handler extracts that value and then compares its fields.

**Step 1: Extract the error.** Declare a variable of type `*anthropic.Error` and let `errors.As()` fill it. A match means that the Claude API sent an error response. If `err` is not `nil` and does not match, the cause is a connection failure, a client timeout, or a connection that dropped in mid-stream.

**Step 2: Compare the code, then the status.** An error code is an optional value that names one cause within a broader error type. Every code has a Go constant of its own.

```go
func describe(err error) string {
	if err == nil {
		return "ok"
	}
	var apierr *anthropic.Error
	if !errors.As(err, &apierr) {
		return "connection failure, timeout, or dropped stream"
	}
	if apierr.ErrorCode() == anthropic.ErrorCodeEnforcedSpendLimitReached {
		return "monthly spend cap reached"
	}
	if apierr.StatusCode == http.StatusTooManyRequests {
		return "other 429"
	}
	return "other error response"
}
```

**Step 3: Handle streams separately.** To detect an error event inside a stream, call `errors.As(stream.Err(), &apierr)`. Comparing such an event against an error status will not identify it, because its HTTP status is either the 200 that opened the stream or is missing. Call `apierr.Type()` to tell stream errors apart.

**Step 4: Keep status and type distinct.** `StatusCode` holds the HTTP status, while `Type()` gives the `error.type` value from the error body. They can point in different directions: a 503 whose body says `overloaded_error` is a 5xx by status and is not a 529. Use `Type()` when the branch should follow the body.